**Our support bot has two MCP servers attached, one for tickets and one for calendars. How can my code tell which server Claude just used?**

Read the `server_name` field. With the MCP connector (beta) in the Claude Messages API, a call to a remote Model Context Protocol tool shows up in the response as an `mcp_tool_use` content block. Besides `type`, the block has four fields: `id` identifies the call, `name` is the tool, `server_name` is the MCP server that provides it, and `input` is the object of arguments.

```json
{
  "type": "mcp_tool_use",
  "id": "mcptoolu_014Q35RayjACSWkSj4X2yov1",
  "name": "echo",
  "server_name": "example-mcp",
  "input": { "param1": "value1", "param2": "value2" }
}
```

Here Claude called `echo` on `example-mcp`. Group these blocks by `server_name` to separate ticket calls from calendar calls.